**`IZoomVideoSDKVideoHelper`**

`IZoomVideoSDKVideoHelper` controls the local user's own camera in the Zoom Video SDK for Linux. It offers `startVideo()` and `stopVideo()`, camera management through `getCameraList()` and `selectCamera(deviceID)`, and `rotateMyVideo()`, which takes 0, 90, 180 or 270. The Zoom plugin's video-sdk skill notes that receiving another user's video works differently: the app subscribes to that user's `GetVideoPipe()`.

```cpp
IZoomVideoSDKVideoHelper* video = video_sdk_obj->getVideoHelper();
video->startVideo();
video->selectCamera(deviceID);
video->rotateMyVideo(90);  // 0, 90, 180, 270
video->stopVideo();
```